Some traffic from Claude Desktop on third-party (3P) leaves the device directly, bypassing the configured proxy. It is also outside the scope of `allowedEgressHosts`, the agent egress allowlist for web-fetch and shell tools. The security update checks of the task virtual machine, the one in which tasks' shell commands run, behave this way when they contact the Ubuntu hosts `ports.ubuntu.com`, `archive.ubuntu.com`, and `security.ubuntu.com`. A firewall can still block those hosts.